Skill and plugin security scanning, a Claude Enterprise feature that looks for signs of misuse, applies to the organization's library and to synced plugins. Every new version of a skill or plugin added to the library is scanned, no matter who adds it. A plugin synced from a repository is scanned whenever a sync brings in a new version. The scan of a plugin includes the skills and hooks that the plugin contains.